A cinema chain's showtimes assistant may switch later from hand-made credentials to automatic ones. The developer writing the Makefile asks whether the deploy targets will need rewriting when that happens.

The final two commands stay put. Both modes of the Anthropic Helm chart for MCP tunnels on Claude Platform (research preview), programmatic access and manual provisioning, end by rendering the manifests for review and then installing:

```bash
helm template mcp-tunnel \
  oci://us-docker.pkg.dev/anthropic-public-registry/charts/mcp-tunnel \
  --version 2.1.0 \
  -n mcp-tunnel \
  -f values.yaml > rendered.yaml

helm install mcp-tunnel \
  oci://us-docker.pkg.dev/anthropic-public-registry/charts/mcp-tunnel \
  --version 2.1.0 \
  --namespace mcp-tunnel --create-namespace \
  -f values.yaml
```

Release name, chart and version match across the pair. The modes differ in the preparation and in the contents of `values.yaml`. He reads `rendered.yaml` between the two commands, so he makes them separate Makefile targets.